**I want to restructure half my deck, but I'm worried Claude will mess with slides I've already polished. What's the safest way to ask?**

For changes across several slides, their order, or the look of the whole deck, write your request in the conversation beside the Claude Slides deck. Identify the slides you mean by number or by title, and Claude is designed to change only those. Two examples: "Slide 4 is a wall of text. Turn it into a chart and one takeaway line." And: "Cut this to a five-slide version for the executive summary, and move the risks slide ahead of the timeline."